MCP clients learn about server-side updates by polling or by holding an SSE connection open, and a standardized callback would let servers push notifications to them. Defining that trigger/callback mechanism, together with the lifecycle of its subscriptions, is specification work carried out in a SEP, a Model Context Protocol specification proposal. Having such a SEP accepted is one of the success criteria of the MCP Tasks and Events Working Group.